**Reading a member's effective role in Claude Enterprise**

On Enterprise plans, one member may belong to several groups, each carrying a custom role with its own grants. The effective role is the combined outcome, and Claude displays it through "View effective role." An admin reaches it from Organization settings > Members or Organization settings > Groups by opening the "⋮" menu on the right side of a member's or group's row.

The modal names the assigned roles and then divides the result into three tabs.

**Capabilities** lists each feature with a "Granted by [role name]" label that identifies the role that turned it on.

**Permissions** lists each admin permission area with its effective level and the granting role. Admin permissions let members into specific administrative areas, billing and privacy for example, without promoting them to Owner. The levels are the ones set on the role editor's Permissions tab: No access, Can view, and Can manage.

**Connectors** lists each connector's effective permission level and the role that supplies it. In the role editor, connectors can be set to Always allow, Always ask (previously Needs approval), or Blocked, whether for all connectors together or customized for one connector or connector tool.

The modal is read-only. Changing what someone can do means editing the roles assigned to their groups.

Two conditions must both hold for the option to appear for a member: their role is set to "Custom," and at least one custom role reaches them through a group. A member with the built-in User, Admin, Owner, or Primary Owner role gets permissions from that role alone, which leaves nothing to compute.